Type coercion in the configuration of Anthropic's computer-use-best-practices quickstart (claude-quickstarts repository) converts string values to the type declared for each field of the `Config` dataclass. The string `"true"` becomes `True`, `"80"` becomes `80`, and `"1280x720"` becomes the tuple `(1280, 720)`. For optional int fields, `"none"` becomes `None`. Pinning the browser viewport through an environment variable relies on the tuple conversion:

```bash
CU_BROWSER_VIEWPORT=1280x720 python -m computer_use "..."
```